# Design note: how a Claude Code goal responds to a failed turn

`/goal` keeps Claude working toward a completion condition across turns, so Claude Code needs a rule for turns that fail. The rule sorts failures by what would make them go away.

**Failures that only you can fix clear the goal.** An exhausted credit balance, a model that isn't available, and a context overflow that auto-compaction couldn't clear are among them. You fix the cause and set the goal again.

**Authentication depends on who holds the credentials.** `/goal` runs in non-interactive mode, in the desktop app, and through Remote Control as well as in a terminal session. Where Claude Code manages its own credentials, an authentication failure clears the goal. Where a host manages them, such as the desktop app or a cloud session, the goal stays active, because the host restores access without your help.

**All other failures leave the goal set.** In an interactive session on Claude Code v2.1.269 or later, Claude Code also prints the cause and takes one of two paths:

- It retries when the failure tends to pass on its own, for instance a dropped connection or an overloaded server. The notice opens with `Goal still active` and gives the wait until the next attempt. Once three automatic retries have been used, the goal pauses instead.
- It pauses when another attempt would hit the same failure. An API rate limit, a claude.ai usage limit, and a hook that ended the turn fall in this group. The notice opens with `Goal paused` and names the cause. If the session is waiting to continue automatically when a usage limit resets, Claude returns to the goal at the reset.